A risk analyst has a checklist that her human reviewers follow for every flagged payment, and she wants an agent to be given an equally explicit routine. Her draft prompt says only "review these transactions."

The Claude Cookbook's fraud-review agent, built on Claude Managed Agents and MongoDB Atlas, writes the routine into its system prompt as numbered steps for each transaction:

1. `get_transaction` reads the record.
2. `verify_mandates` validates the AP2 mandate chain (signature, constraints, double-spend). A failure means an immediate rejection, and the remaining steps are skipped.
3. `hybrid_search_similar_frauds` retrieves similar cases that were already decided.
4. `detect_fraud_ring` runs on the sender's `account_number` to check for ring or mule patterns.

The prompt then tells the agent to weigh the precedents, the ring signal, the amount and its confidence. It must make exactly one terminal call: `escalate`, which hands the case to a human, or `record_decision`, which stores an approve or reject verdict.